**`ant apply` problems in the Daily brief quickstart**

`ant apply` shows two known symptoms in the Daily brief quickstart for Claude Managed Agents. If it plans 3 resources instead of 5, the memory stores in `deployment.md` are written as `memory_store_id: ./...` and must instead be entries of this form:

```yaml
- path: ./memory_store_x.yaml
```

If it says it cannot tell what kind of resource `vault.yaml` is, either the file lost its `type: vault` line or `ant` is older than 2.0.